Deciding what goes into `AGENT["system"]` is the exercise itself in Anthropic's Agent Battle workshop, so Claude is barred from proposing its contents while helping with setup. Changing `my_agent.py` and launching `python3 my_agent.py` are likewise left to the participant, with Claude handing over once `▸ ready` is reached. The value of the participant's `ANTHROPIC_API_KEY` must never be printed in the chat. All four limits are written into the `/cwc-setup` Claude Code command in the anthropics/cwc-workshops repository.